**Q: For Claude Desktop single sign-on I was going to match gateway accounts on email address, since everyone has one. Any reason not to?**

Yes: emails and names can change, and a gateway user record keyed on email won't survive that. Key the record on the identity provider's immutable user ID, which stays the same. The claim to read from the token that Claude Desktop sends depends on the provider:

* **Microsoft Entra ID**: `oid`
* **Okta and most other OIDC providers**: `sub`

In LiteLLM, you name the claim with `user_id_jwt_field` under `litellm_jwtauth`. For Entra ID, that line is:

```yaml
user_id_jwt_field: oid
```

For Okta, set the same field to `sub`.